An entry lands in your organization's Compliance API activity log any time someone views or rotates the token of an MCP tunnel, a Claude Platform feature in research preview. Viewing happens on the tunnel detail page of the Claude Console, in the **Token** row. There a copy icon puts the value on hand for the secret store of the tunnel stack that runs in your network, once the value has been fetched. The control that fetches it is the eye icon, **Show token**.